A beekeeping log has two tiny functions: one reads the outdoor thermometer, and one marks a hive as inspected and returns nothing. The developer wonders how much wrapping each answer needs before it goes back to Claude.

Very little is required by the Claude API. A successful reply is a `user` message with a `tool_result` block whose `tool_use_id` repeats the `id` of Claude's `tool_use` request:

```json
{
  "role": "user",
  "content": [
    {
      "type": "tool_result",
      "tool_use_id": "toolu_01A09q90qw90lq917835lq9",
      "content": "15 degrees"
    }
  ]
}
```

The block's `content` field is optional, so the inspection function needs no placeholder text. Its block can be only this:

```json
{ "type": "tool_result", "tool_use_id": "toolu_01A09q90qw90lq917835lq9" }
```

The empty block is still sent, because every `tool_use` block gets a result.